**Q: We enabled message threads on the Claude API, our logs show zero errors, yet some calls got slower. How is that possible?**

A message thread can fail silently. Normally each call after a conversation's first is a continue that sends only the new messages. When a continue can't go on, the whole conversation is sent again, and that path is slower than using no thread at all.

Clean logs don't rule this out. An SDK helper may perform the resend, or drop the thread entirely, with no error reaching your application code. Look at request sizes instead: large requests after a conversation's first are the sign that the full history went out again.